**What learners build in AI Fluency for Scientists (beta)**

AI Fluency for Scientists (beta) on Claude Academy has learners build three things during the course:

- a workspace where Claude already knows their research, so they stop explaining it;
- an agent that finds the new papers in their field and reports to them every week;
- a benchmark of five tasks that shows whether a new model is better at their work.